A graduate student mapping a literature review has been opening each paper by hand to collect passages about one researcher before asking Claude for a profile. In the Claude Cookbook knowledge graph guide, the Python function `summarize_entity(name)` gathers that material automatically. Each node in the NetworkX graph `G` records the titles of documents that mention it in `source_docs`, and the function pools their text:

```python
docs_with_entity = G.nodes[name]["source_docs"]
excerpts = "\n\n".join(
    f"[{d['title']}]\n{d['text']}" for d in documents if d["title"] in docs_with_entity
)
```

Every matching document appears as its title in square brackets followed by its text, and the result goes into the prompt for `claude-sonnet-5-5`. The function takes only a name as its argument. It reads the module-level `G` and the `documents` list built earlier in the notebook, so both must exist before the student calls it.